A meetup organizer is writing the "bring this with you" email for a group that will build agents to read company filings. For Anthropic's Research Desk workshop on Claude Managed Agents (in the anthropics/cwc-workshops repository), the list has three items. Each attendee needs an Anthropic API key with Managed Agents access, found in the Claude Console under Settings → API keys. Each needs Node.js 22+, which this command checks:

```bash
node --version
```

The third item is an email address for the SEC. EDGAR, where the desk's agents pull SEC filings, requires a contact identity on automated requests, and any real address works. The key and the address later go into `.env.local` as `ANTHROPIC_API_KEY` and `EDGAR_IDENTITY`.